**We only use transcripts occasionally. Can the Compliance API stay off until we need one?**

*Claude Enterprise org. My plan: leave it disabled, then enable it on the day I want to read a local session transcript from last month.*

That plan won't get you last month's transcript. For Claude Enterprise organizations, local session transcript content is captured only while Anthropic's Compliance API is on. With it off, the content isn't captured, and it can't be retrieved later. Enabling the Compliance API starts capture from that point, covering nothing from the off period.

To be able to read a transcript afterward, the Compliance API has to be on while the session runs. You then retrieve it using a Compliance Access Key with `read:compliance_user_data`, created in claude.ai.